Feedback and tone that better fit an engaging user experience were the reasons COO Taylor Malmsheimer gave for Section's switch from GPT-4 to Claude. The company had built its initial prototype on GPT-4, then settled on Claude, whose version Anthropic's case study leaves unspecified, because in Section's assessment it performed better as a strategic thought partner. The product in question was the AI coach ProfAI.